**Q: My MCP server runs on a box I only reach over SSH, and there's no browser on it. Am I stuck without the Inspector?**

No. The MCP Inspector, the tool for exploring Model Context Protocol servers, has a terminal interface called the TUI. It gives you the same interactive exploration of tools, resources, and prompts as the Inspector's web client, and you start it by passing the `--tui` flag:

```bash
npx @modelcontextprotocol/inspector --tui node build/index.js
```

That example launches it with an ad-hoc stdio server. A remote host over SSH is one of the situations the TUI suits. The others are a locked-down environment and a plain preference for staying in the terminal.